A team that runs one agent on Claude Platform on AWS and another on Microsoft Foundry can give Claude an advisory token countdown for its agentic loop in both places. The same is true on the Claude API and on Claude Models on Google Cloud, in its Anthropic managed and its Google managed forms. On all five the capability is in beta, so requests have to include the beta header `task-budgets-2026-03-13`. The capability is called task budgets.